**I'd rather avoid the terminal. How do I let my Claude Code project use a folder on my laptop from the desktop app?**

You do it through Remote Control, the feature that lets a thread in a Claude Code project (public beta) run on your computer. On the computer that holds the folder:

1. Check that Claude Code is v2.1.302 or later.
2. In the Claude desktop app, set the Remote Control dropdown to either **Continue and start new sessions** or **Only start new sessions**.
3. Add the folder to the **Folders** list in the app's settings.

Threads can run there as long as the app stays open. If the dropdown doesn't appear for you, the terminal is the fallback: run `claude remote-control` in the folder and leave it running. On Team and Enterprise plans, an Owner must have Remote Control on for the organization.